A developer building a new Model Context Protocol (MCP) server that needs model-generated text may consider asking the client to perform the generation. The specification advises against it: new implementations **SHOULD NOT** take up that mechanism, and those already built on it **SHOULD** switch to direct integration with LLM provider APIs. The mechanism is MCP Sampling, and the advice follows from its deprecation as of protocol version `2026-07-28`.